A junior faculty member has rated his planned study for how much it could matter, and the result is discouraging. He also suspects he is judging it by the wrong yardstick.

Both worries appear as red flags in the Skill 9 Meta-Framework of the scientific-problem-selection skill in Anthropic's Bio-Research plugin. In impact assessment (Skill 3), a researcher selects an optimization function suited to the project type and scores the project on its two axes. Scoring LOW on both axes means returning to Skill 1, the ideation stage, to find a higher-impact angle. An optimization function mismatch also means returning to Skill 1, this time to reframe the problem.

The destination is the same, but his task there depends on which flag he raised: a stronger angle for low scores, a reframing for a mismatch.